The top-level `status` field in a response from the Claude API's beta `mcp_oauth_validate` endpoint gives the overall verdict of the validation probe, the live test of a vault's MCP OAuth credential against its configured MCP server. Its type is `BetaManagedAgentsCredentialValidationStatus`, and it holds one of three strings: `"valid"`, `"invalid"` or `"unknown"`. A value of `"valid"` reports that the credential successfully authenticated against its MCP server.